`hooks/register.ts` is the module of Claude Code's diff mod, the plugin that provides the `/diff` pane, and everything under `hooks/` is its parts. The module hooks these engine events: `session.start`; `ui.render` of `PromptHint` and of `Pane`; `command.run` of `diff`, `clear` and `resume`; the pane's `ui.close`, `ui.scroll`, `ui.focus` and `ui.key`; `tool.call` of `Edit`, `Write`, `NotebookEdit`, `Bash` and `PowerShell`; `turn.complete`; and `prompt.submit`.